`MAX_WAIT_SECONDS = 600` caps a single wait in Anthropic's Python async tool loop tutorial for the Claude Messages API, and `MAX_IDLE_SECONDS = 1800` caps how long the loop waits for a running call after Claude ends its turn. Both numbers are choices made by this program, so an application can pick its own. The second should be longer than the application's slowest tool takes.

```python
MAX_WAIT_SECONDS = 600
MAX_IDLE_SECONDS = 1800

wait_tool = {
    "type": "wait_20261101",
    "name": "wait",
    "max_wait_seconds": MAX_WAIT_SECONDS,
}
```